Step 2 of the exam-forecast skill in the claude-for-legal law-student plugin reads each past exam and records seven things:

- format: number of questions, length, time limit, open or closed book
- subject coverage: which topics were tested and in what proportion
- question style: issue-spotter, single-issue deep, policy essay, short-answer MBE-style (MBE being the Multistate Bar Examination), or a mix
- fact-pattern density
- recurring traps
- the policy vs. doctrine ratio
- unusual structures, such as an essay-plus-MBE hybrid or a moot court scenario